**I was planning to purge our Claude request logs every week to keep things tidy. Bad idea?**

A week falls short of what Anthropic suggests. For Claude Models on Google Cloud (Google managed), Anthropic recommends keeping at least the last 30 days of logs. It gives two reasons: the logs help you understand your activity, and they help you investigate possible misuse.

The logs in question are the prompts and completions recorded by Agent Platform's request-response logging service. Turning that service on doesn't give Google or Anthropic any access to your content. Thirty days is the recommended minimum, so set your cleanup schedule to retain that much or more.